**Q: We have about 300 contracts and a fixed set of columns to fill in. With Anthropic's corporate-legal plugin, should these go straight to Kira?**

Probably not as a first move. The ai-tool-handoff skill in the corporate-legal plugin (claude-for-legal repository) tells Claude to try native tabular review before any handoff:

```
/corporate-legal:tabular-review
```

For anything the user's environment can handle, such as a few hundred documents with a defined column schema, the skill says tabular review is faster to set up, has no per-document cost and keeps the work product local. It reserves handoff to Luminance or Kira for three cases: the corpus is genuinely too large, the team already has a license and workflow, or the matter requires a tool with a validated provenance chain. If your team already licenses Kira and has a workflow for it, the second case applies.